`GET /v1/deployment_runs/{deployment_run_id}` returns one deployment run in Claude Managed Agents (beta header `managed-agents-2026-04-01`), meaning the record of a single trigger attempt. The Python SDK form is shown below. One place to obtain the ID is a `deployment_run.*` webhook event, which carries it as `data.deployment_run_id`. Those events are emitted for scheduled runs; manual runs do not emit them.

```python
run = client.beta.deployment_runs.retrieve(run_id)
```